**I only need the latest exchange in a remote Claude session. My idea: download all the messages and pick the highest `created_at`. Anything simpler?**

Ask the Compliance API (Claude Enterprise only) for the reverse order. The remote session messages endpoint returns oldest first by default, and `order=desc` puts the newest messages at the top:

```bash
curl --fail-with-body -sS -G \
  "https://api.anthropic.com/v1/compliance/apps/sessions/remote/cse_01WpQrStUvXyZaBcDeFgHjK6/messages" \
  -H "x-api-key: $ANTHROPIC_COMPLIANCE_ACCESS_KEY" \
  -H "anthropic-version: 2026-10-21" \
  --data-urlencode "order=desc"
```

Your timestamp approach is also unreliable. A message's `created_at` is a commit timestamp, and consecutive messages can share one or be slightly inverted. The highest value may not belong to the last message, and sorting on the field can scramble the conversation. Rely on the position of each message in the sequence the API returns.